**Q: I've been staring at ASM fields like `"viable-cell-density": {"value": 2500000, "unit": "(cell/mL)"}` and wondering how a nested thing like that ends up in a spreadsheet. What does `flatten_asm` do with them?**

It splits them into a value column and a unit column. The `flatten_asm` function in the instrument-data-to-allotrope flattening guide (bio-research plugin, anthropics/knowledge-work-plugins) labels this case the "value datum pattern": a measurement field that is a dict containing a `value` key. Here `meas` is one measurement and `row` is its output row:

```python
for key, value in meas.items():
    if isinstance(value, dict) and "value" in value:
        # Value datum pattern
        col = key.replace("-", "_")
        row[col] = value["value"]
        if "unit" in value:
            row[f"{col}_unit"] = value["unit"]
    else:
        row[key.replace("-", "_")] = value
```

Your example yields `viable_cell_density` holding 2500000 and `viable_cell_density_unit` holding `(cell/mL)`. The unit column is written only when a `unit` key is present. Any other field is copied as is, with hyphens in its key replaced by underscores.